**How do I sign in the CI box that smoke-tests our runner image?**

*I'm new to this. We have a permanent build machine, and a script on it should start sessions in our Claude Code self-hosted environment.*

Run this once, interactively, on the machine that executes the script:

```bash
claude auth login
```

Sign in with a user account dedicated to automation. The login gives Claude Code the claude.ai OAuth token that `claude -p ... --environment` and `claude -p ... --cloud` require, since neither accepts an API key. The login doesn't last forever: its refresh-token grant is capped at 30 days from the initial login, so plan to repeat the command interactively on that host. Self-hosted environments, which run cloud sessions on your own runner image, are a public beta for Team and Enterprise plans.